**Q: New to this. Our Docker Compose install of self-hosted Claude Managed Agents 0.17.0 uses short hostnames like `proxy`. Should I rename them all before upgrading to 0.20.0?**

Not all of them. Hostnames with no dot stop resolving after an upgrade from 0.17.0 or earlier, but the remedy depends on where the name appears.

If it's part of an `issuer_url`, a vault credential, or a URL used by an existing session, keep the name, since tokens and credentials depend on it. Open `docker-compose.yml` and map the name to its address under `extra_hosts` for `cma-server`. Repeat the mapping for any `cma-egress` service.

Every other dotless name for an outside host should be changed to the fully qualified name.